Autosheet, a Google Sheets plugin in the Claude marketplace, takes two inputs from the user: a prompt written in plain language and a Google Sheets URL or ID. The user gives both to Claude, and Autosheet launches an agent on that spreadsheet. The agent inspects the spreadsheet, plans the steps, performs the work and reports back with the result.